**Financial Dashboard Creation with Claude Skills**

Financial Dashboard Creation is the first use case in the Claude Cookbook notebook "Claude Skills for financial applications", published October 15, 2025. Working in Python with Anthropic SDK 2.0.0 or later and the model `claude-sonnet-5-5`, it uses Claude's Excel, PowerPoint and PDF Skills to produce three kinds of output: multi-sheet Excel models with formulas and charts, executive PowerPoint presentations, and professional PDF reports.